**I assumed tacking `--append-system-prompt` onto the end of my wrapper's exec line always adds to the server's prompt. One of our older self-hosted runners errors out instead. Is it version dependent?**

Yes. In Claude Code self-hosted environments (public beta, Team and Enterprise plans), this wrapper command behaves in three ways:

```bash
exec "$CLAUDE_RUNNER_CLAUDE_BIN" "$@" --append-system-prompt "$(cat /opt/team-instructions.md)"
```

* **v2.1.283 or later**: the control plane's prompt is used first, then your text.
* **v2.1.281 or v2.1.282**: it exits with `Cannot use both --append-system-prompt and --append-system-prompt-file`.
* **Earlier versions**: your text replaces the control plane's prompt, and no error appears.

The oldest runners can therefore look fine while dropping the server's appended instructions. For anything before v2.1.283, update first, or move your own text to the runner image's `CLAUDE.md`.